At a museum, a digitisation tool has an agent write catalogue descriptions for hundreds of scanned objects. The curator's screen turns green whenever the background job ends, including jobs that were halted halfway.

The tool uses dynamic workflows in Claude Managed Agents (beta, `managed-agents-2026-04-01`), where an agent starts a workflow run for work with many pieces. Each run closes with `workflow_run.status_ended`, and the handler should branch on `result.type` before anything else. In Python, with `result` as a dict:

```python
kind = result["type"]
if kind == "completed":
    label = "Finished, awaiting review"
elif kind == "stopped":
    label = "Stopped"
elif kind == "error":
    label = "Could not finish"
else:
    label = "Ended some other way"
```

`completed` reports that the workflow finished, not that its work passed. `stopped` covers both the agent stopping the run and the session being archived, without saying which. The `else` branch is needed because the set of values can grow.